Three tickets sit on the board at a sheet-music transcription service: one for asking Anthropic for pending agent work, one for routing each request, and one for running the requested tool on the company's machine. A Python developer has been assigned all of them.

A single SDK class covers the three. For self-hosted sandboxes in Claude Managed Agents, where tools execute on infrastructure the developer controls, `EnvironmentWorker` wraps the poll -> dispatch -> tool-execute loop:

```python
from anthropic.lib.environments import EnvironmentWorker

worker = EnvironmentWorker(
    client,
    environment_id=environment_id,
    environment_key=environment_key,
    workdir="/workspace",
)
task = asyncio.create_task(worker.run())
```

Here `client` is an `AsyncAnthropic(auth_token=environment_key)` client. The `.run()` method is the always-on mode: it keeps looping until it is cancelled. To stop it, cancel `task` instead of killing the process, so the worker stops its in-flight work item and uploads changed memory files before exiting.